A support operations lead wants a weekly count of who or what fed events into her team's Claude remote sessions: people, bots or automated feeds. The Compliance API endpoint `GET /v1/compliance/apps/sessions/remote/{claude_remote_session_id}/messages` supplies this. On an entry whose `delivery` has `type` `poll_event` (an event delivered to the session), the `sender` object says who sent it.

Its `type` takes five values. `slack_user` carries `user_id`, `slack_bot` carries `bot_id`, and `subscribed_source` carries `name`, the name of a source the session subscribed to. `server` means the server itself sent the event, and `unknown` marks a sender this API version does not describe yet. Her report also needs a bucket for null, because `sender` is null when the server recorded no single sender. Wake-ups, reactions from several people and some bot posts are examples.